**Q: My chat logs sometimes have two user messages in a row. Do I need to merge them myself before putting them in a Message Batch request? And how long can the history be?**

No manual merge is needed. Claude models are trained to operate on alternating `user` and `assistant` turns, and consecutive `user` or `assistant` turns in a request are combined into a single turn.

The history goes in the `messages` parameter of the request's `params`. It holds the prior conversational turns, and the model generates the next Message. Each entry is an object with a `role` and `content`, and a single `user` message is enough:

```json
[{"role": "user", "content": "Hello, Claude"}]
```

A single request is limited to 100,000 messages.